**The `resumption` object inside `stop_details`**

`resumption`, nested in `stop_details`, reports whether a paused turn can continue under Resumable Messages, a beta feature of the Claude API (header `resumption-2026-10-08`). When resuming is possible, it has this form:

```json
{"type": "available", "token": "..."}
```

Two other types exist today. One is `unavailable`, and the other, `available_on_other_model`, appears at a refusal. That set can grow, so a client should compare the type with `available` instead of ruling out the others one by one.